The developer of a malware analysis dashboard calls Claude from her team's AWS account. To show Anthropic that the account is theirs, she plans to email screenshots of the cloud console, hoping that their Cyber Verification Program approval will then apply.

Claude Platform has a defined process for this: linking a cloud account, which can be an AWS account, Google Cloud project, or Azure subscription. Linking has three stages.

1. **Identify the account.** She enters its ID in the Verification Portal, where organizations request Anthropic's programs.
2. **Grant verification access.** An admin of the account runs a short setup in the cloud. Anthropic gets read access that differs by cloud and can be removed later.
3. **Verify.** The portal checks the result, and the account ends up showing as Linked.

Only an administrator can run the setup, which is why it proves control. Unlinking can be done only by Anthropic.